**Code review question: a colleague breaks out of the stream at the first evaluation event with "end" in its name. Why does that make me nervous?**

Because "end" there refers to one grading pass. In Claude Managed Agents (beta), `span.outcome_evaluation_end` fires when the grader finishes scoring a single iteration of an outcome. If its `result` is `needs_revision`, the agent starts another iteration and the session keeps running, so the loop would quit in the middle of the work. Even `max_iterations_reached` may be followed by one final revision.

Ask your colleague to record the result from that event and exit only on the idle condition, shown here in TypeScript syntax:

```typescript
event.type === 'session.status_idle' && event.stop_reason?.type !== 'requires_action'
```